**Q: Planning capacity for an MCP tunnel in Claude Enterprise, deployed with Helm. Should I expect one set of pods for the tunnel client and a second set for the proxy?**

No, there is a single set. Every pod that the chart creates runs two things: the tunnel client and the proxy (`mcp-proxy`). The naming can hide this, because the chart applies the word `gateway` to the pods and also to the proxy. In `values.yaml`, `gateway.replicaCount` (2 by default) sets the number of pods, while `gateway.image` points to the proxy's image, `tunnel-gateway`. The client's image, `tunnel-client`, is set under `tunnel.client.image`. For capacity, leave room for three pods that each request 1 CPU and 1 GiB of memory: two run, and a rollout adds one.